Inside the container that runs a chess-tutoring app, Claude API calls have always authenticated through `ANTHROPIC_API_KEY`. The developer wants to reuse that container for a one-off job that registers the company's own encryption key, so she adds an admin token as a second environment variable and assumes the newer one wins.

It doesn't. When `ANTHROPIC_API_KEY` and `ANTHROPIC_AUTH_TOKEN` are both set, the Python SDK's `anthropic.Anthropic()` client sends the API key, and so does the `ant` CLI. The Admin API calls for customer-managed encryption keys (CMEK) on Claude Platform need an access token with the `org:admin` scope, so the token has to be the credential that goes out. Before running the job, she removes the API key from its environment:

```bash
export ANTHROPIC_AUTH_TOKEN="<access-token>"
unset ANTHROPIC_API_KEY
```